**Q: How do I create the server object with the TypeScript MCP SDK?**

Call `new McpServer()` with a name and a version. In the TypeScript SDK for the Model Context Protocol (MCP), version 2.0.0 or higher, the class is imported from `@modelcontextprotocol/server`. The weather server tutorial creates the instance inside a `buildServer()` function with the return type `McpServer`, and the same function registers both tools, `get_alerts` and `get_forecast`, on that instance. The tutorial requires Node.js 24 or higher.

```typescript
import { McpServer } from "@modelcontextprotocol/server";

function buildServer(): McpServer {
  const server = new McpServer({
    name: "weather",
    version: "1.0.0",
  });

  // Register get_alerts and get_forecast here with server.registerTool()

  return server;
}
```